**I'm reusing my Bedrock IAM policies for Claude Platform on AWS. Is the action prefix still `bedrock`?**

No. Claude Platform on AWS has its own namespace, `aws-external-anthropic`, which serves as both the SigV4 service name and the IAM action namespace. Actions take the form `aws-external-anthropic:<Action>`.

Access control itself is ordinary AWS IAM: with standard policy syntax, you grant or deny specific API actions on specific workspaces. This statement allows inference on all workspaces:

```json
{
  "Effect": "Allow",
  "Action": ["aws-external-anthropic:CreateInference"],
  "Resource": "arn:aws:aws-external-anthropic:*:*:workspace/*"
}
```

That statement alone isn't a complete policy. Each principal that calls the API also needs permission for `sts:GetWebIdentityToken` and `sts:TagGetWebIdentityToken`.